**We sized our pipeline for 5,000,000 input tokens per minute on Build with Claude Opus 5.6 and now want Claude Fable 5.2. Same budget, presumably?**

Resize it, because Fable's token limits on the Claude API are lower. On Build, Claude Fable 5.2 gets 1,500,000 input tokens per minute (ITPM) and 300,000 output tokens per minute (OTPM). Start allows 500,000 ITPM and 100,000 OTPM, and Scale allows 4,000,000 ITPM and 800,000 OTPM.

Fable 5.2 has that allowance to itself. Claude Fable 5.1 and Fable 5 have identical numbers in a second pool that the two of them share. None of this covers Claude Mythos 5.2, Mythos 5.1, or Mythos 5, which share their own set of limits.